**Q: A teammate just says "our Zoom Contact Center integration is broken." What should I find out before debugging?**

The Contact Center forum-questions reference in the Zoom plugin, a partner-built Claude plugin in Anthropic's knowledge-work-plugins repository, lists five routing questions to ask first:

1. **Surface:** the Contact Center app in the Zoom client, a web SDK/campaign embed, Smart Embed, or a REST API workflow.
2. **Runtime:** web, Android or iOS, and the exact SDK version.
3. **Auth context:** app type, scopes, token owner and Contact Center admin role.
4. **Resource target:** queue/flow/engagement IDs and the expected channel (`voice`, `video`, `chat` or callback).
5. **Failure proof:** the exact endpoint or event, the full response code and message, and one representative payload.